`settings` on a Slack channel is a record of what that channel stores, with inherited values left out. It is therefore not the channel's effective configuration in the Claude Tag API, the beta that Claude Enterprise organizations use to manage Claude in Slack. Take `enabled`: when it is `null`, the channel inherits whether Claude is on. To check the outcome, read what applies in the channel.